A freelance photographer named Dae-ho tried several AI tools to mock up a portfolio site, and every result looked like the same template with different colors. He wants pages that look like his own choices, and he wonders what a design tool would be built on underneath.

The Claude marketplace listing for Subframe speaks to both points. It describes Subframe as a visual design tool built on HTML and CSS. It also claims that users can design or redesign mobile and desktop app screens and websites "that reflect your taste, not generic AI slop." That phrase is the listing's own description of the product. For Dae-ho, the website case applies: he would add the Subframe plugin to Claude, sign in with the Subframe account it requires, and design the portfolio on the canvas in chat.